**Our counting helper has one model ID hard-coded. We now call several Claude models. Is that a problem?**

It can be, because the Claude token counting endpoint counts under the tokenizer of whichever `model` you pass. A tokenizer is what splits text into tokens, and Claude models don't all share one. Claude Fable 5.2, for instance, uses the tokenizer introduced with Claude Opus 4.7, which yields roughly 30 percent more tokens than models before Claude Opus 4.7, depending on content. A helper pinned to an older model would undercount for it. Pass the ID of the model that will really receive the prompt. With the Python SDK:

```python
import anthropic

client = anthropic.Anthropic()

def count(model, messages):
    response = client.messages.count_tokens(model=model, messages=messages)
    return response.json()

print(count("claude-fable-5-2", [{"role": "user", "content": "Hello, Claude"}]))
```